Display names of Jira Cloud custom fields are not stable, while their ids are, according to the jira-api skill in Anthropic's `claude-tag-plugins` repository. The REST API also shows custom fields by id throughout, always in the pattern `customfield_NNNNN`. Working out which identifier belongs to which named field requires the field mapping, and the platform API supplies it at this path:

```
/rest/api/3/field
```